**Q: If the triage of a received DMCA notice recommends fighting back, does Claude roll straight into drafting the counter-notice?**

Not immediately. The `/ip-legal:takedown` skill in Anthropic's anthropics/claude-for-legal repository does link the two modes: a `--respond` triage that recommends a counter-notice chains into the counter mode.

```
/ip-legal:takedown --counter
```

That handoff has two conditions. The triage memo, which is the document `--respond` writes with its options and recommendation, must have been reviewed, and the decision to counter must have been made deliberately. A recommendation in the memo is not enough to start the draft. The skill describes a counter-notice as a sworn statement that consents to federal jurisdiction and as the step before litigation.